**Making Claude's designs and decks follow a brand**

To have Claude apply a company's colors, type, logos, and rules to the designs and slide decks that it makes in Claude Desktop on third-party (3P), the brand is written down as plain files in a folder. That folder is called a design system. Support starts in Claude Desktop 5.11492.0 and depends on **Artifacts** being turned on along with at least one of **Design** and **Slides**. An organization that turned on only **Slides** needs version 6.6395.0 or later, since earlier versions require **Design**.